**Our bootstrap server wants basic credentials. Can I just put `user:pass@` in the URL for Claude Desktop?**

Use the `bootstrapHeaders` key instead. In Claude Desktop on third-party (3P) deployments, the bootstrap server is the HTTPS endpoint that returns a per-user JSON config overlay, and `bootstrapHeaders` ("Bootstrap request headers") holds HTTP headers that the app sends on every bootstrap config fetch. It is an object that maps header names to values, and it has been available since version 1.32885.1:

```json
{
  "bootstrapHeaders": {"Authorization": "Bearer …"}
}
```

Header values are masked in diagnostics and telemetry. Set the key in an MDM (mobile device management) profile or the local configuration file, because Claude Desktop ignores it in a bootstrap server's response.